Claude Duet, Anthropic's research-preview agent powered by Opus 5.5, can send the user a morning brief and flag what needs them in their inbox and calendar. It can draft replies, which the user then approves. Beyond messages and scheduling, Claude Duet can also put together a brief, a deck or a dashboard.